**Skip all approvals** is an approval mode that some scheduled tasks in Claude Cowork can run in. Despite the name, Claude still asks before using a connector tool that the person has set to **Always ask**. For most other actions in this mode, Claude doesn't pause to ask for permission, and nothing checks those actions automatically.